# How to bring an existing Slack workspace under Terraform without losing its Claude Tag settings

A Slack workspace can already hold Claude Tag settings before Terraform ever manages it, for example ones saved from claude.ai. The `anthropic_beta_claude_tag_slack_workspace` resource, part of the public-beta Anthropic Terraform provider, clears stored settings that its configuration omits, so the order of work matters.

1. **Find the workspace's identifier.** It starts with `slws_` and goes in `id`, one of the resource's two required arguments. The other is `settings`, the workspace's own settings.

2. **Do not rely on a first plan to show what would be lost.** The first apply clears any stored `enabled`, `instructions`, `model`, `environment_id` and `guest_policy` that `settings` leaves out, and the plan does not list them.

3. **Import the workspace, then run a plan.** This is the way that the provider's documentation gives to see what is stored before anything changes.

4. **Copy each value worth keeping into `settings`.** Whatever is still missing gets cleared and becomes inherited. A cleared setting's old value cannot be restored.

5. **Apply.**

6. **If the apply fails because the API would not clear a setting, add the stored value.** The API can refuse to clear `guest_policy`, which governs what Claude does in a channel while a Slack guest is in it. It refuses to clear an `environment_id`, the environment that Claude's sessions run in, when that value names a restricted runner pool. In either case the apply fails and changes nothing. Put the stored value into `settings` and apply again.